The Test stage, Stage 4 of Anthropic's AI-native SDLC playbook, rests on two ideas: every session checks its own work before a human sees it, and the configuration that steers the agent gets regression-tested like the code it writes. The playbook advises always giving Claude a way to verify its work, whether tests, a build or a screenshot diff. Its reasoning is that when an agent produces the code, a late signal means a person has to check all of the output, and that person becomes the bottleneck.